**What a worker LLM receives**

A worker in the Claude Cookbook's orchestrator-workers pattern is an LLM that completes one subtask assigned by the central orchestrator LLM. During the execution phase each worker is given three things: the original task, the type and description of its own subtask, and any additional context that was provided. Supplying the original task alongside the specific instructions is a deliberate design decision, made so that workers have better context.